**A reviewer needs to vet agent memories before the next run**

*Our support lead wants to check what our Claude Managed Agents agent saved this week and fix wrong entries. Must we prompt the agent to edit its own notes?*

No. A memory store is a workspace-scoped collection of small text documents that persists across sessions, and your own code can manage its contents directly. In the Python SDK, the host-side methods live under `client.beta.memory_stores.memories`: `list`, `retrieve`, `create`, `update` and `delete`. They run outside any agent session and are meant for review workflows like yours, for correcting bad memories, and for seeding a store out-of-band.

Memory stores are in public beta. The SDK sets the `agent-memory-2026-07-22` header on these calls automatically. Don't add `managed-agents-2026-04-01` to them, because sending both headers on a memory store request returns a 400.